**Reaching Claude through Google's managed offering**

A small studio runs a real-estate listing tool on Google Cloud, and its setup notes say that Claude access is the kind that Google manages. The TypeScript developer has started writing her own HTTP wrapper because she assumed no ready-made client existed.

The Anthropic TypeScript SDK already supports this platform, named Claude Models on Google Cloud (Google managed). She installs the package for it:

```bash
npm install @anthropic-ai/vertex-sdk
```

It provides the `AnthropicVertex` client, which is the one to use for the Google managed offering.

Two offerings share the Google Cloud name, so the words in parentheses decide the package. Google managed pairs with `@anthropic-ai/vertex-sdk` and `AnthropicVertex`. Claude Models on Google Cloud (Anthropic managed) uses a separate package, `@anthropic-ai/google-cloud-sdk`, whose `AnthropicGoogleCloud` client is in beta.